Developers who want quicker answers in Code sessions, and whose organization accepts paying more per token, can get them without a drop in quality on some Claude models. The feature is called fast mode. In Claude Desktop on third-party (3P) 20.10192.0 or later, the option isn't open to users until an administrator enables it model by model, for models whose provider offers it. The administrator does that in the `inferenceModels` list by giving each eligible model's entry the field `supportsFastMode` with the value `true`.